For people who want an AI assistant to work with their email and mailbox data through requests in natural language, the Claude marketplace on claude.com has a listing with an "Add to Claude" option. Its stated purpose is letting AI assistants access and manage emails. The listing is titled Zoho Mail, and the product goes by two names there: the Zoho Mail MCP Server and the Zoho Mail MCP connector.